**Elevator version, please: what problem do Inference hooks solve, and who writes the code?**

They let a Claude Enterprise organization enforce its policies inline, meaning before Claude acts. Governed prompts are sent to an AI security server, which answers allow or deny. Tool calls are sent as well when **Validate tool calls** is on, and details of some uploaded files can be sent through file checks, which are in beta.

The AI security server is an HTTPS service that your organization or its security vendor operates. Security and compliance teams are the ones who use the feature to enforce data policies, while developers build the server that evaluates each request and returns the verdict.